The platform team behind a warehouse inventory dashboard already has an identity provider issuing short-lived tokens to its servers. They are adding login through Claude accounts and would like the back end to prove who it is with one of those tokens instead of a stored secret.

Sign in with Claude, in beta, supports this through a client assertion: a short-lived JSON Web Token (JWT) issued by the team's identity provider. The JWT's `aud` claim has to be the **Expected audience** shown on the app's **Client authentication** tab, so the team reads that value before configuring the token. When authenticating to `auth.claude.com`, the back end puts the JWT in the `client_assertion` field and the JWT bearer type in `client_assertion_type`. In Python, the type is a constant:

```python
JWT_BEARER = "urn:ietf:params:oauth:client-assertion-type:jwt-bearer"
```